**`agents.update()` from `coordinator` to `multiagent_20261001`: send everything**

`agents.update()` moves a Claude Managed Agents (beta) agent off the older `coordinator` type in one call, provided the call holds the complete new `multiagent` block. Changing the type replaces the block wholesale, and any member not sent takes its default. This Python value, for instance, carries the roster but no `workflows` member:

```python
multiagent={
    "type": "multiagent_20261001",
    "subagents": {"type": "enabled", "predefined_agents": [reviewer.id]},
}
```

The migrated agent ends up with dynamic workflows, the background runs of many agents, switched on.